**Q: Surely a Claude Managed Agents event stream replays whatever happened before I connected? I'd planned to send the prompt and subscribe afterwards.**

It doesn't replay. A session's event stream, delivered as server-sent events (SSE), carries only the events that occur after the stream opens. Reverse your order and use the "stream-first" pattern: open the stream, then send the user message. In the Anthropic Go SDK:

```go
stream := client.Beta.Sessions.Events.StreamEvents(ctx, session.ID, anthropic.BetaSessionEventStreamParams{})
defer stream.Close()

if _, err := client.Beta.Sessions.Events.Send(ctx, session.ID, anthropic.BetaSessionEventSendParams{
    Events: []anthropic.BetaManagedAgentsEventParamsUnion{{
        OfUserMessage: &anthropic.BetaManagedAgentsUserMessageEventParams{
            Content: []anthropic.BetaManagedAgentsUserMessageEventParamsContentUnion{{
                OfText: &anthropic.BetaManagedAgentsTextBlockParam{Text: "Review the auth module"},
            }},
        },
    }},
}); err != nil {
    panic(err)
}
```

After the send, read events with `for stream.Next()` and `stream.Current()`. With your original order, any event that occurred between sending and subscribing would not arrive on that stream.